**Calling Update Plugin Marketplace with curl**

Update Plugin Marketplace in the Claude API can be called from a shell with curl. The command below sets the default installation setting of the marketplace in `$MARKETPLACE_ID` to `available`. `$ANTHROPIC_API_KEY` must be an Admin API key with the `write:plugins` scope. The method works for Claude Enterprise organizations only, and not for Claude Platform (Claude Console) organizations or organizations with HIPAA readiness enabled.

```bash
curl https://api.anthropic.com/v1/organizations/plugin_marketplaces/$MARKETPLACE_ID \
    -H 'Content-Type: application/json' \
    -H 'anthropic-version: 2026-10-21' \
    -H "Authorization: Bearer $ANTHROPIC_API_KEY" \
    -d '{
          "default_installation_preference": "available"
        }'
```